**Parsing Claude code execution responses: what does a shell command look like, and how do I match it to its output?**

It arrives as two blocks. The `server_tool_use` block records the call, and the `bash_code_execution_tool_result` block after it points back through a `tool_use_id` equal to the call's `id`:

```json
{
  "type": "server_tool_use",
  "id": "srvtoolu_01B3C4D5E6F7G8H9I0J1K2L3",
  "name": "bash_code_execution",
  "input": {"command": "echo hello"}
},
{
  "type": "bash_code_execution_tool_result",
  "tool_use_id": "srvtoolu_01B3C4D5E6F7G8H9I0J1K2L3",
  "content": {
    "type": "bash_code_execution_result",
    "stdout": "hello\n",
    "stderr": "",
    "return_code": 0,
    "content": []
  }
}
```

The command text is in `input.command`. Inside the result, the `bash_code_execution_result` object provides `stdout`, `stderr`, `return_code` (0 means success), and a nested `content` list. That inner list holds `file_id` entries for files the command left in `$OUTPUT_DIR`, its output directory.